**A flag I copied from a colleague's old pipeline may not exist anymore. How can I tell which options the Claude Code CLI in my GitLab job really accepts?**

Ask the CLI from inside the job. The exact flags and parameters can differ from one version of `@anthropic-ai/claude-code` to another, so a command written for your colleague's version isn't guaranteed to match yours. Add a step that prints the supported options:

```yaml
script:
  - claude --help
```

Running `claude --help` in the job reports on the version installed there, which is the one your pipeline depends on. Also note that Claude Code for GitLab CI/CD is in beta, and its features and functionality may evolve.